**Q: Claude Tag has instructions on bundles and also on workspaces and channels. I have a note on how to query our warehouse and another about how one channel likes replies. Where does each go?**

Decide by what the guidance belongs to. A bundle is a named set of connectors and other access that Claude takes on wherever it applies, and its **Instructions** section is meant for guidance that should move along with those connectors. The warehouse note fits there, so it follows the warehouse connector into every channel that gets the bundle.

Workspace or channel instructions are for guidance attached to a place. The note about one channel's reply preferences belongs in that channel's instructions.